**So in `modernize-transform` the tests get written before the new code, and they decide when it's finished. Correct?**

Correct. Step 1 of the Code Modernization plugin's command spawns the test-engineer subagent to write characterization tests, which capture what the legacy module does. Each observable behavior becomes a test with concrete input and expected output derived from the legacy logic, written to `modernized/$system/$module/src/test/`. These tests define "done". Each one names the `RULE-NNN` id(s) it pins, from `analysis/$system/BUSINESS_RULES.md`, in its name or a one-line comment. No credential from legacy code becomes a fixture: the tests use fake same-shape values and read anything live from environment variables. Claude shows you the test file and needs your yes before going on.